An investigator using Claude for Manufacturing receives an appendix of evidence: a timeline aligned across sources with its verified skew and residual uncertainty, a computed statistical process control view, a lot analysis, the checks that came back clean, those that could not run, and all cited files. It accompanies ranked causal chains, each link showing For and Against, each candidate with its own Confirm test and Kill test, followed by a single cheapest discriminating test. The 8D report is drafted in the plant's or customer's controlled template from `onboarding`, without house styling. The `root-cause-capa` skill specifies these deliverables.